# Safari, Firefox and mobile browsers compared for the Zoom Video SDK

The Zoom plugin for Claude, part of the anthropics/knowledge-work-plugins repository, records separate limitations of the Zoom Video SDK for web on Safari, Firefox and mobile browsers. Its troubleshooting guide's entries line up as follows.

| Area | Safari | Firefox | Mobile browsers |
|---|---|---|---|
| Virtual background | Not supported, and blur is not available | Requires version 90+ | No entry |
| Screen sharing | Requires macOS 15+, otherwise use Chrome or Firefox | No entry | Limited, so share from desktop |
| Other problems | Some audio issues: enable `patchJsMedia: true` | Some WebRTC issues: use Chrome if critical | Performance issues: lower the video quality |
| Camera switching | No entry | No entry | Use the `MobileVideoFacingMode` enum |

Virtual background separates the two desktop browsers most clearly. A Firefox user below version 90 can fix the problem by updating, whereas on Safari the feature is unsupported and the app needs an alternative.

Screen sharing has a further failure that the guide lists apart from any one browser. `startShareScreen()` fails or shows nothing when it receives the wrong kind of element, a video where a canvas was needed or the reverse. The stream reports which one to use:

```javascript
if (stream.isStartShareScreenWithVideoElement()) {
  const video = document.getElementById('share-video');
  await stream.startShareScreen(video as unknown as HTMLCanvasElement);
} else {
  const canvas = document.getElementById('share-canvas');
  await stream.startShareScreen(canvas);
}
```

A true result calls for the video element, passed with the TypeScript cast `video as unknown as HTMLCanvasElement`. A false result calls for the canvas.